To keep a Zoom meeting's stored state from receiving the same update twice, the partner-built Zoom plugin in anthropics/knowledge-work-plugins tells developers to apply an idempotency key while processing webhook events. Webhooks here are the real-time updates that Zoom sends to the app's ingress, where the signature is verified and each event is enqueued before a projection worker changes meeting state. This advice on duplicates appears under "Event Processing Rules" in the plugin's `general` skill reference titled "Meeting + Webhooks + OAuth Refresh Orchestration".